**Decision guide: report it, flag it or decline to choose**

The guidance file "Absent is not zero, and stale is not current," shared across Anthropic's Claude for Manufacturing plugin, gives its skills a test to run before reporting any figure: "ask what would make it look like this if the plant were fine, and what would make it look like this if the data were broken." If the skill cannot distinguish the two, it says that and does not pick one. The questions below apply the guidance to specific cases.

**Does a date fall after the time of the run?**
If it is a due or promised date, it is a commitment and raises no freshness concern. If it is a created, modified or transaction date, the system's clock is ahead or its data was seeded wrong. The data is untrusted, not fresh. The skill records a critical freshness finding that names the data source and its latest future timestamp, and it states no age or "as of" for that data.

**Does the same key appear twice?**
A production work order listed twice with different quantities is a finding. Both entries are shown, and neither is chosen silently.

**Do two counts differ by an order of magnitude?**
One of them is measuring something else. The output reports which was used and the reason.

**Has this problem happened before?**
When there are no prior records to check, the wording is "no searchable history available." Saying nothing would be read as "no recurrence," a claim much stronger than the evidence allows. When the part or process is new, it has nothing to recur against, and the skill states that instead of calling a first occurrence isolated.